`onUserJoin` and `onUserLeave` are user callbacks on `IZoomVideoSDKDelegate`, the session event interface of the Zoom Video SDK for Linux. The API reference in the partner-built Zoom plugin (anthropics/knowledge-work-plugins) gives both an `IZoomVideoSDKUserHelper*`, the user management helper, and a list of users. `onUserHostChanged` gets that helper with one user. `onUserManagerChanged` and `onUserNameChanged` get the user alone.

```cpp
virtual void onUserJoin(IZoomVideoSDKUserHelper* pUserHelper,
                       IVideoSDKVector<IZoomVideoSDKUser*>* userList) = 0;
virtual void onUserLeave(IZoomVideoSDKUserHelper* pUserHelper,
                        IVideoSDKVector<IZoomVideoSDKUser*>* userList) = 0;
virtual void onUserHostChanged(IZoomVideoSDKUserHelper* pUserHelper,
                              IZoomVideoSDKUser* pUser) = 0;
virtual void onUserManagerChanged(IZoomVideoSDKUser* pUser) = 0;
virtual void onUserNameChanged(IZoomVideoSDKUser* pUser) = 0;
```